An administrator who wants dynamic workflows and the bundled workflow commands switched off in Claude Code across an organization can do it with one Boolean in managed settings:

```json
{
  "disableWorkflows": true
}
```

User, project, and local settings files accept the key too, and it affects everyone the chosen file reaches. Its default is `false`, which does not force workflows on. With `disableWorkflows` at `false` or absent, the plan's default and the `enableWorkflows` setting determine the outcome.